**Two places to look after a CloudFormation failure**

You have two ways to learn why the CloudFormation deploy of a customer-owned bucket for Enterprise Frontier Safeguards (EFS, in beta) failed. In the AWS CloudFormation console, the stack's **Events** tab is one. The other is a pair of read-only commands, listed beneath the deploy command in the Claude Console's **Create in AWS** step. If neither explains it, your Anthropic account team should get all of the output. To keep your AWS session token out of that output, run every command without `--debug`.